A maintainer of an open-source game engine wants Claude Code to keep its auto memory, the directory Claude reads from and writes to, in a custom folder for everyone who clones the repository. He wonders whether committing the choice will take effect on contributors' machines.

The key he needs is `autoMemoryDirectory`, and Claude Code accepts it in all four kinds of settings file: user (`~/.claude/settings.json`), project (`.claude/settings.json`), local (`.claude/settings.local.json`) and managed, which an organization deploys.

```json
{
  "autoMemoryDirectory": "~/my-memory-dir"
}
```

Committing it comes with a condition. A cloned repository can supply project and local settings files, so Claude Code honors the key from those two files only under the workspace trust rule that also governs hooks. A contributor who wants the folder without depending on the repository's files can set the key in user settings.